Two players in Jun's Windows board-game app need their pieces to move in sync during a video call, and Jun doesn't want those moves cluttering the chat. He also plans to send cursor positions and wonders how often he can do so.

The Zoom Video SDK for Windows has a custom signaling channel for this, `IZoomVideoSDKCmdChannel`, available from `getCmdChannel()`. According to the Zoom plugin's Windows API reference, from the partner-built plugin in anthropics/knowledge-work-plugins, it is limited to a maximum of 60 messages per second. `sendCommand(user, command)` sends to one user, and `sendCommandToAll(command)` broadcasts to everyone. Both return `ZoomVideoSDKErrors`.

Jun can broadcast each move with `sendCommandToAll(command)` and direct player-specific updates with `sendCommand(user, command)`. Cursor positions change rapidly, so he has to keep his sending rate within 60 messages per second.